**My `except ResultError` block never runs. The `except ProcessError` above it gets everything. Bug in the Python Agent SDK?**

It's the clause order. In the Python Claude Agent SDK, `ResultError` is a subclass of `ProcessError`, so `except ProcessError` catches both. `ResultError` is raised when the Claude Code CLI reported an error result before exiting, and a bare `ProcessError` when it exited with a nonzero code without reporting one.

To treat them differently, list the more specific class first:

```python
try:
    ...  # code that uses the Agent SDK
except ResultError as e:
    ...  # the CLI reported an error result
except ProcessError as e:
    ...  # nonzero exit with no error result
```

This applies from `claude-agent-sdk` 0.2.140. Earlier versions raised error-result exits as a plain `Exception`.